Every `sub` value that Microsoft Entra issues for a managed identity is a canonical GUID of the same length, 36 characters. A prefix made of the whole object ID can therefore match that one subject only. Anthropic federation rules, which govern token exchange for the Claude API, can rely on this when matching an Azure workload's subject, either next to the `claims` map or as its replacement. Do not assume single-subject matching for other subject formats: the behavior is a property of Entra's GUIDs rather than of `subject_prefix` itself.